`span.end()` closes the custom OpenTelemetry span that wraps an Anthropic TypeScript SDK call. It is written in a `finally` block, so the span ends even when the call throws. The span is supplied by `tracer.startActiveSpan` as the argument of its async callback, and the tracer is obtained from `trace.getTracer`, with `trace` imported from `@opentelemetry/api`.

```typescript
import { trace } from "@opentelemetry/api";

const tracer = trace.getTracer("my-service");

await tracer.startActiveSpan("summarize_issues", async (span) => {
  try {
    // await the SDK call here
  } finally {
    span.end();
  }
});
```